**My old trick for fresh mockups was adjusting `temperature` and regenerating. Now that we're on Claude Opus 4.8, where should the variety come from?**

Get it from the prompt. If `temperature` was your tool for design variety, the recommended approach on Claude Opus 4.8 is to make the model pitch alternatives first and build afterward:

```text
Before building, propose 4 distinct visual directions tailored to this brief (each as: bg hex / accent hex / typeface — one-line rationale). Ask the user to pick one, then implement only that direction.
```

Each proposal carries a background color, an accent color, a typeface and a short reason. This pattern yields meaningfully different directions across runs, breaks the model's cream-and-serif default, and leaves the final choice with the user.